What `cmek_preserve` reports is a changed retention state, whoever caused the change. This Access Transparency event, delivered on the Claude Platform Compliance API Activity Feed, is written when Anthropic keeps content beyond the standard retention window. A human reviewer can initiate the preservation, and so can an automated safety pipeline; the event appears in both cases. Ordinarily, preservation follows human review of the content.